Anyone checking when Claude Sonnet 5.5 became supported in the Claude Desktop app is looking for the release dated 2026-09-27. That release was v2.9939.4, which came three days after v2.9939.2 (2026-09-24). It shipped with Claude Code 2.1.284 bundled, and Sonnet 5.5 support was its General release note.